A form in a dog-walking marketplace's admin panel lets staff set up timed agent jobs, and its "opening instruction" box is marked optional. The developer planned to send an empty list whenever the box is blank.

Claude Managed Agents does not allow that for a scheduled deployment (beta header `managed-agents-2026-04-01`), the object that creates a session on each cron firing. The `initial_events` field, which kicks off every run, must contain at least one starting event, and that event must be a `user.message` or a `user.define_outcome`. The box should therefore be mandatory, and its text can be wrapped like this:

```json
"initial_events": [
  {"type": "user.message", "content": [{"type": "text", "text": "Check today's unassigned walks."}]}
]
```

A `user.message` fits conversational runs and runs without checkable output. For a job that produces one deliverable, such as a report, the default is `user.define_outcome` with a starter rubric for grading the result.